In a résumé-polishing app, a user clicks "Redo" after a rewrite stalls partway, and the page then shows the old fragment with a fresh rewrite stacked below it. The turn had no usable token, and the developer wants a clean do-over.

Resumable Messages (Claude Platform, beta header `resumption-2026-10-08`) calls this starting again, and it takes three actions:

1. Send the request with no resumption token, the value that would otherwise resume the turn.
2. Leave out all content blocks that the unfinished turn produced.
3. Clear that turn's output from what the user sees.

The stacked text came from skipping the third action. If the turn stopped because the context window was full, the developer also shortens the conversation before starting again.